Building a lead-and-helper agent system would take a drone-mapping startup some engineering time. Before committing, its developer asks whether a simpler change to the coding agent could give the same quality for the money.

Anthropic compared the two on its 134-task coding benchmark on Claude Managed Agents (October 21 to 23, 2026). The simple option sends some tasks to Claude Opus 5.5 at `low` effort and the rest to `medium`. At equal cost, Claude Opus 5.5 with Claude Haiku 5.5 subagents passed 0.5 percentage points more than that split with a delegation prompt (2.3 fewer to 3.2 more) and 1.1 more without it (1.2 fewer to 3.3 more). That is neither above nor below it.

The split is a calculated straight line between the `low` and `medium` results, not an actual run, so the startup should test it on real tasks first.